The calendar list tag in the Zoom Calendar API works on a user's own calendarList. Per the Calendar reference of the partner-built Zoom plugin in anthropics/knowledge-work-plugins, `ListcalendarList` lists the calendars in it and `InsertcalendarList` inserts an existing calendar. `GetcalendarList`, `PatchcalendarList` and `DeletecalendarList` get, update and remove one calendar in the list, identified by `{calendarId}`.

```
GET    /calendars/users/{userIdentifier}/calendarList               ListcalendarList
POST   /calendars/users/{userIdentifier}/calendarList               InsertcalendarList
GET    /calendars/users/{userIdentifier}/calendarList/{calendarId}  GetcalendarList
PATCH  /calendars/users/{userIdentifier}/calendarList/{calendarId}  PatchcalendarList
DELETE /calendars/users/{userIdentifier}/calendarList/{calendarId}  DeletecalendarList
```